During classroom visits, a principal notices a pattern. The stronger readers debate an interesting question about a novel while the students who are behind fill in repetitive worksheets. She asks whether lessons adapted with Claude are designed to avoid that split.

Rule R2 in the English language arts (ELA) reference of Anthropic's `k12-lesson-differentiation` skill addresses it directly. The skill builds three tiers, Below, At and Above, and the rule states: "Engagement must be preserved at the Below tier." Claude is told not to assign richer texts or prompts to the At and Above tiers while giving drill-like work to Below.

Under the rule, all tiers work with the same text and the same essential question. The difference between tiers lies in "different supports, not different tasks", so the Below group takes up the same question as its classmates.